**Errors deep into a long session**

Nadia, a site reliability engineer, marked a gateway model as handling 1M tokens in her company's Claude Desktop on third-party (3P) configuration without checking its real limit. Short chats work, but long sessions now end in provider errors and no longer condense themselves.

She declared a context window larger than the model accepts, using `supports1m` and `prefer1m` on its `inferenceModels` entry. When the model accepts less than the declared window, requests past its real limit fail at the provider. Compaction, which shortens a long conversation to fit the window, may not rescue the session: through a gateway, the session then compacts only if the gateway forwards the provider's too-long error unchanged. Nadia should remove the declaration from this entry and keep a larger window only for models that accept the larger requests.